Customer-owned storage changes more than where data lives for Enterprise Frontier Safeguards (beta) on Claude Platform on AWS. First, using your own bucket can turn on Access Transparency, the record of Anthropic personnel access to covered data, and that change is permanent. Second, it requires Anthropic Human Review to be off. People at your organization must then review Safety Cases themselves.